**`invalid_token` and `unauthorized` (401 errors)**

`invalid_token` and `unauthorized` are the two 401 errors in the table of common authorization errors in the Zoom plugin's authorization-patterns reference. `invalid_token` means the token expired or was revoked, and the listed fix is to refresh the token or re-authenticate. `unauthorized` means that no token was provided, and the listed fix is to include the Authorization header. The reference is part of the partner-built Zoom plugin for Claude.